**A friend and I run a tiny design studio, just the two of us. I remember looking at Claude's Team plan and seeing you had to pay for five seats. Is that still how it works?**

That was the earlier rule, and it has changed. Anthropic announced on July 16, 2026 that it had lowered the minimum for new Claude Team plans from five seats to two. The reason it gave was to let a small team get a business plan without paying for five seats. A two-person studio can now order two seats at Team checkout on claude.ai, provided the Team plan is available in its location.